A Legacy ZDR request is how a customer of Claude in Microsoft Foundry asks for legacy zero data retention, one of Anthropic's data handling arrangements. The request can go to either the customer's Anthropic account team or the customer's Microsoft seller. Only eligible customers can obtain the arrangement, and Anthropic must approve it. Until Anthropic enables Legacy ZDR for the Azure subscription, it remains off for that subscription's calls.